Before building a Zoom Team Chat integration, a developer needs a Zoom account and one of three kinds of standing on it, according to the `build-zoom-team-chat-app` skill in Anthropic's knowledge-work-plugins repository. Being the account owner qualifies, and so does being an admin. The third option is turned on by going to User Management, then Roles, Role Settings and Advanced features, and enabling the role called "Zoom for developers".